**Async tools: a possible 404 on continue requests**

Async tools are unsupported in some cases on message threads, the beta Claude Messages API feature that keeps a conversation on the server. A continue request, which sends only the messages since the previous response, can return a 404 error if it contains a `tool_result` block with `status: "running"`. The same can happen when it contains a later block for such a call. The 404 is possible, not certain.